# Halving the cost of a large volume of Claude requests

A developer with many Claude requests to run can pay half the standard API price and gain throughput by giving up immediate responses. The requests, each an ordinary Messages API request, are submitted as a group and processed asynchronously. This pattern is called batch processing, and the Claude Platform feature that implements it, with its 50 percent cost reduction, is the Message Batches API.